**Claude Tag changed its disconnect message to something about a "fresh machine". What do I do?**

Wait for Claude to post in the Slack thread. When the sandbox machine running a Claude Tag session stops mid-turn and Claude restarts on a new one, it edits the disconnect message to read:

> I've restarted on a fresh machine. Uncommitted changes from before the restart may not have carried over, so I'll re-check my work before continuing. No need to mention me.

You don't need to mention `@Claude`. Claude re-checks its earlier work and then continues the task. The re-check is there because files and drafts that existed only on the stopped machine may not have carried over to the fresh one.